**Q: Exact steps to make someone a Claude Ship admin? Will they keep their current Admin role?**

They won't keep it. On the Enterprise plan, an Owner does the following:

1. In **Organization settings > Roles**, add a role. Under **Admin permissions**, set **Claude Ship Admin** to **Can manage**. Under **Capabilities**, leave on only the features that the member uses in their own work, then save.
2. In **Groups**, add a group with that role and the member.
3. In **Members**, or in your identity provider if it manages roles, set the member's role to **Custom**.

Switching to Custom removes the member's built-in role, such as User or Admin. They can then manage Claude Ship's Code Review, PR Steward, and Claude Approvals agents for all repositories.